**I assumed every Claude API request has to carry `x-api-key`. Is that true for the compliance artifact metadata call too?**

For `GET /v1/compliance/apps/artifacts/{artifact_version_id}`, the `x-api-key` header is optional. The endpoint lists two headers: `anthropic-version`, a string, and `x-api-key`, an optional string. A request can leave `x-api-key` out and send a compliance API key as a Bearer token in the `Authorization` header, as this one does:

```bash
curl https://api.anthropic.com/v1/compliance/apps/artifacts/$ARTIFACT_VERSION_ID \
    -H 'anthropic-version: 2026-10-21' \
    -H "Authorization: Bearer $ANTHROPIC_COMPLIANCE_API_KEY"
```

Keep the `anthropic-version` header in place, since only `x-api-key` is marked optional.